**Payout demo in "Latency Optimization on the Claude API"**

The Claude Cookbook "Latency Optimization on the Claude API", published November 2, 2026, compared two ways for Claude Opus 5.5 at medium effort to total a year of Texas insurance payouts from a tool that returned 20 rows per page. Direct tool calls took 46.8 seconds and 5,262 output tokens. Programmatic tool calling, where the model writes one script that makes the tool calls from a code execution container, took 36.0 seconds and 816 output tokens. Both runs gave the correct answer. Latency changes with service conditions, so these timings may not replicate.